Claude 3D Builds, in beta on Pro, Max, and Ultra plans, sends a design to a 3D printer through its Build it view. Open Build it; if the print bed isn't shown, click "Parts," then "View bed." Choose the printer and click "Download 3MF." Open that file in the printer's slicer, the software that prepares a model for printing. Finally, check the settings and turn on supports if the design needs them.